# Worked example: running MCP tunnel setup with a setup token

An engineer is deploying a Claude Enterprise MCP tunnel with Docker Compose and has chosen the setup token option. A setup token comes from an Owner and lets the stack's setup component add its certificate authority (CA) through the tunnel certificate API, which is in beta.

She first confirms that the tunnel client config, `config/tunnel-client.yaml`, is in place for her one route, `search`:

```yaml
relay:
  tunnel_id: ${TUNNEL_ID}
  token_file: /etc/tunnel-client/connect-token
proxy:
  url: http://mcp-proxy:8080
  allow_non_loopback: true
drain_timeout: 60s
servers:
  - name: search
```

The `${TUNNEL_ID}` placeholder is still literal, as it should be. She has also run `chmod 644 config/*.yaml` on this file and the proxy config.

From the deployment directory, she starts the setup component and pastes the token when prompted:

```bash
(
  printf 'Setup token: '; read -rs API_TOKEN; echo
  export API_TOKEN
  docker compose run --rm -T -e API_TOKEN setup </dev/null
)
```

The shell reads the token into `API_TOKEN`, exports it, and passes it to the container with `-e`. Setup writes two things into `data/`: its CA and the server certificate for the proxy. If a CA is already present there, setup keeps it.

Her first attempt fails. She leaves `data/` where it is, corrects the setup error, and runs the same command a second time. This time the log's last line reads `init completed successfully`, which is the sign that setup passed.